**Q: Does error code 2 from the Zoom Video SDK for Windows mean I forgot to initialize the SDK?**

No, that is code 3. In the `ZoomVideoSDKErrors` table from the Windows troubleshooting guide in the Zoom plugin for Claude, the first four codes are these:

- 0, `Success`: the operation succeeded.
- 1, `Wrong_Usage`: the API was called incorrectly, so check the API documentation.
- 2, `Internal_Error`: the SDK had an internal error, often because video is not ready yet.
- 3, `Uninitialize`: the SDK was not initialized, so call `initialize()` first.

For code 2, look first at whether the video was ready when you made the call.